A garden-design tool tidies up after each client project, and two bugs have surfaced in its cleanup job. Sometimes the request to put a session away is rejected. Other times it succeeds, and the planting plan that the agent wrote can no longer be fetched.

Both follow from how archiving works in self-hosted Claude Managed Agents. The server can refuse to archive a session whose state is `running`, so the job should wait until the session has left that state. Archiving also removes the session's volume, so files under `/workspace` must be copied out before the archive request, not after.

The corrected order is to wait until the session isn't `running`, copy the needed `/workspace` files, and then archive. If the job goes on to delete a session that uses a memory store, it waits 2 minutes after archiving so the sandbox can save its changes.